Presence on disk decides whether the larger report viewer can be offered for a self-contained Claude app eval. If the files are there, a user finishing `/claude-api build-eval` may copy them into the committed eval directory at a size of roughly 1 MB. If they are missing, the offer is not made, and the claude-api skill's lite builder covers the need. The files in question are `build-report.mjs` and `lib/`, which together make up the full viewer.